**Q: Downloaded a community .blend file with a monster Geometry Nodes tree. I want to understand it before I touch anything, and ideally keep the notes with the file. Options?**

Connect Claude Desktop to Blender with the Blender connector and have Claude walk through it. Claude can explain each node group in the order data flows through the modifier, then write its notes as frame labels inside the node editor so the explanation is saved in the file. Try:

"Walk through the Geometry Nodes modifier on the active object. Explain what each node group does in the order data flows through them, and write your notes as frame labels inside the node editor so the explanation is saved in the file."

The labels reach disk when you save in Blender.